**Incident review: an MCP lookup sat idle behind a video render**

*System.* A media agent runs on `claude-opus-5-6` through the Claude Messages API. Its custom `render_video` tool is handled with async tools, so the application first answers with a `tool_result` that has `status: "running"` and supplies the outcome later. The declared wait tool is what Claude calls when it has nothing else to do until a result arrives. The agent also reaches an asset catalog through the MCP connector.

*What happened.* During a render, one response ended with `stop_reason` `tool_use`. It contained a wait call and an `mcp_tool_use` block for a catalog lookup. The application's rule was to leave every wait call unanswered until some job finished, so it sent nothing for the rest of the render. The lookup didn't run during that time.

*Cause.* No later block in the response used the `mcp_tool_use` block's `id` as its `tool_use_id`, so the lookup had no result yet. The API runs such a call only when the next request arrives, and the same is true of a `server_tool_use` block without a result. Holding the wait call postponed that request, and the lookup with it.

*Fix.* Before holding a wait call, the application now checks for a `server_tool_use` or `mcp_tool_use` block that lacks a result. If one exists and `stop_reason` is `tool_use`, it answers all of the response's `tool_use` blocks, the wait call included, in a single `user` message without delay. That message has room for async traffic: the first result of a newly called slow tool can be a running result, and late results of earlier calls can go in it too.

*Unchanged.* When a response has no unfinished server tool or MCP connector call, the application still leaves the wait call unanswered until a result is ready.